**Q: Permission request hook, TS Agent SDK. What's in the payload?**

A hook callback for the `PermissionRequest` event receives a `PermissionRequestHookInput`, which adds two required and two optional fields to `BaseHookInput`, besides `hook_event_name: "PermissionRequest"`. The required ones are `tool_name`, a string, and `tool_input`, typed `unknown`, so TypeScript makes you narrow it before reading its properties. The optional ones are `permission_suggestions`, an array of `PermissionUpdate`, and `mcp_server`, an `McpServerProvenance`. Either can be absent, so check for `undefined` before using them.

```typescript
type PermissionRequestHookInput = BaseHookInput & {
  hook_event_name: "PermissionRequest";
  tool_name: string;
  tool_input: unknown;
  permission_suggestions?: PermissionUpdate[];
  mcp_server?: McpServerProvenance;
};
```